**The Claude OpenAI SDK compatibility feature is marked "stable", so that means it's cleared for production traffic?**

No. The OpenAI SDK compatibility layer, which lets an official OpenAI SDK send requests to the Claude API, does have stable status on the Claude API. Its primary purpose, though, is testing and comparing model capabilities. For most use cases, Anthropic doesn't consider it a long-term or production-ready solution.

It fits when you already have OpenAI SDK code and want to see how Anthropic models handle your workload. That takes only a few code changes: the base URL, the API key and the model name, plus a workspace header for certain keys. Treat it as a quick route to an evaluation. The native Claude API is the one that gives the best experience and the full feature set.